The simple async tools loop for Claude Managed Agents (beta) exits at the first `session.status_idle` event whose stop reason isn't `requires_action`. In Python, the exit test is:

```python
if event.stop_reason.type != "requires_action":
    break
```

That design rests on three assumptions: the agent makes one tool call, the session has no budget, and no other call waits on the client. An application built on the loop also has to handle failures, including an event stream that ends early.